A tax-estimate tool for freelancers takes a messy list of invoices and expenses and asks Claude for a quarterly figure. Its developer wants people to see how the number is being worked out while they wait, then see the figure itself.

Thinking on the Claude API, the work Claude does before it answers, fits this because the task depends on steps. Stream the response, display the thinking summary as it arrives, and display the answer after it. Anthropic's example "Streaming thinking summaries" covers exactly this order.

Avoid the `display` value `"omitted"` here, because it sends no thinking text ahead of a streamed answer. Plan for replies without a summary too: with adaptive thinking, Claude decides per request whether to think. Claude Fable 5.2 (`claude-fable-5-2`) thinks before almost every reply at `high` effort and higher.